Some rows in a monitoring table have an empty column, and the developer of an apartment-hunting assistant suspects a bug in his HTTP wrapper. The column records which project area of the Claude Platform account handled each call, copied from the `anthropic-workspace-id` response header.

The wrapper may be fine. That header holds the `wrkspc_`-prefixed ID of the workspace a credential resolved to, and the Claude API leaves it out in two situations:

- The request failed before authentication completed, for example with a 401 error.
- The credential does not resolve to a workspace, for example on Admin API requests.

His table mixes chat traffic, calls rejected with 401, and an admin script that lists workspaces, so blanks are expected on the last two. The column should be optional. A blank should not be read as "default workspace", because requests that resolve to the default workspace do get the header.